**Q: I thought going through AWS meant plain text generation only. Can Claude run code or use Skills on Claude Platform on AWS?**

Both work, along with much more. On Claude Platform on AWS you get:

- **Agent Skills**, pre-built and custom, passed in the same `container.skills` parameter that the Claude API uses. The pre-built PowerPoint, Excel, Word and PDF Skills need no extra setup.
- **The code execution tool**, which runs code in Anthropic's managed sandbox.
- **Tool use**, with all of its capabilities.
- **Streaming** of responses in real time over SSE.
- **Batch processing** for high-throughput workloads.
- **The Files API**, for uploading files and referencing them across requests.

These are available because Claude Platform on AWS uses the Claude API endpoints directly.